An engineering manager has inherited a half-finished Zoom embed for a real estate agency's virtual tours and needs an ordered way to review it with a new hire. The Zoom plugin in Anthropic's knowledge-work-plugins repository supplies that order in its Meeting SDK Web Component View 5-Minute Preflight Runbook, which is meant for use before deep debugging. It has eight parts:

1. Confirm the integration surface.
2. Confirm required credentials.
3. Confirm lifecycle order.
4. Confirm event/state handling.
5. Confirm cleanup and upgrade posture.
6. Run quick probes.
7. Use the fast decision tree.
8. Consult the source checkpoints.

The first five parts are confirmations of how the app is set up. The quick probes test init/auth, join/start and media controls, the decision tree maps symptoms to causes, and the checkpoints list official docs and raw docs.